**I've built several MCP servers. What response shape should `tools/call` use when input validation fails, according to SEP-1303?**

Return a JSON-RPC `result` in place of an `error`. SEP-1303, a Final Model Context Protocol proposal created on 2025-08-05, calls this a Tool Execution Error. The validation message goes into a text item in `content`, and the result is flagged with `isError`. For a `book_flight` call with a past departure date, its example response is:

```typescript
response: {
  ...
  "result": {
    "content": [
      {
        "type": "text",
        "text": "Dates must be in the future. Current date is 08/08/2025"
      }
    ],
    "isError": true
  }
}
```

Protocol changes made after the SEP was finalized aren't reflected in it, so confirm details against the current MCP specification.